**Watching raw Zoom video captured on Windows**

To view headerless YUV video recorded from a Zoom meeting, a developer tells ffplay three things: the frame dimensions with `-video_size`, the pixel layout with `-pixel_format yuv420p`, and the lack of a container with `-f rawvideo`. With 1280x720 standing in as an example size, the full line reads:

```cmd
ffplay -video_size 1280x720 -pixel_format yuv420p -f rawvideo output.yuv
```

This playback command comes from zoom-meeting-sdk-windows, the Zoom plugin skill in anthropics/knowledge-work-plugins that covers the Zoom Meeting SDK for Windows.